**Q: I have two enterprise apps for Claude in the same Entra tenant. That's one identity provider, right?**

No, that counts as two. In Claude centralized management, an identity provider means one SSO application in your identity service, together with its SCIM provisioning if you use directory sync. An enterprise application in Microsoft Entra ID or an app integration in Okta are typical examples. The tenant isn't the unit, so two SSO applications are two identity providers even when they share one. Each identity provider has at most one directory, meaning the users and groups it syncs through SCIM. Connecting several is a beta feature for parent organizations enrolled in centralized management, on Enterprise plans and Claude Platform.